**Why do my skill rows have no `product` field?**

*I expected every skill usage row to say whether it came from Claude Code, chat or something else. Mine don't. Was the field removed?*

It exists, but Get Skill Usage (`GET /v1/organizations/analytics/skills`) includes `product` only when the request grouped by it:

```
group_by[]=product
```

The value is then one of the canonical Cost & Usage product names: `chat`, `claude_code`, `cowork`, `office_agent` or `chat_cowork_unified` (Chat and Cowork unified, which is Cowork's features inside claude.ai chat). Individual Office apps are not product values. For an `office_agent` row, the per-surface breakdown across Excel, Outlook, PowerPoint and Word sits in its `office_metrics` object. A Claude Enterprise plan and an API key with the `read:analytics` scope are required.